The host of a pub quiz emails the answer sheet to her co-host a day early and wants it locked so that nobody peeks by accident. Anthropic's pdf skill, part of the anthropics/skills GitHub repository, password-protects a PDF with the Python library pypdf:

```python
from pypdf import PdfReader, PdfWriter

reader = PdfReader("input.pdf")
writer = PdfWriter()

for page in reader.pages:
    writer.add_page(page)

# Add password
writer.encrypt("userpassword", "ownerpassword")

with open("encrypted.pdf", "wb") as output:
    writer.write(output)
```

The steps run in a set order. Every page is copied into a `PdfWriter`, then `writer.encrypt("userpassword", "ownerpassword")` is called, and only afterward is the file written. The call takes two values, a user password first and an owner password second. She replaces both placeholders with her own choices and sends `encrypted.pdf`.